Portfolio management is a common use case of Claude for Financial Services, and it covers two activities. The product monitors positions across portfolios, and it tracks performance against benchmarks. Claude for Financial Services gives financial professionals direct access to essential data sources through a unified interface, and it is built for research and analysis, not investment advice.